A legal team with no Slack, document storage or scheduling connector can still use Anthropic's AI governance plugin, because file access is enough for its core features. A feature whose connector is missing is designed to switch to manual steps, so the gap does not produce a silent failure. The connectors in question are Slack, scheduled-tasks and a document store such as Box, SharePoint or Google Drive. The check for them happens during the cold-start-interview skill of ai-governance-legal, in the claude-for-legal GitHub repository.